**Q: I like being explicit, so my client always sends a `thinking` value. What replaces `disabled` when I port from Opus 4.8 to Fable 5.2?**

Drop the field. Your Opus 4.8 code works because Opus 4.8 and Opus 4.7 accept this setting:

```json
{"thinking": {"type": "disabled"}}
```

Fable 5, Fable 5.1 and Fable 5.2 all respond to it with a 400 on the Claude API. The fix on those three models is to omit the `thinking` parameter entirely. If a single client talks to both Opus 4.8 and Fable 5.2, make it attach `disabled` only to the Opus 4.8 or 4.7 requests and build the Fable requests without the key.